# Following two events through a synchronous Claude stream pipeline (Java)

A streamed Claude response in the Anthropic Java SDK is a sequence of `RawMessageStreamEvent` objects. Tracing individual events through the pipeline below shows why its steps come in this order.

```java
MessageAccumulator messageAccumulator = MessageAccumulator.create();

try (StreamResponse<RawMessageStreamEvent> streamResponse =
         client.messages().createStreaming(createParams)) {
    streamResponse.stream()
        .peek(messageAccumulator::accumulate)
        .flatMap(event -> event.contentBlockDelta().stream())
        .flatMap(deltaEvent -> deltaEvent.delta().text().stream())
        .forEach(textDelta -> IO.print(textDelta.text()));
}

Message message = messageAccumulator.message();
```

**An event that carries text.** It leaves `stream()` and meets `peek()`, where the accumulator records it. The first `flatMap` calls `event.contentBlockDelta()` and passes on the content block delta event. The second calls `deltaEvent.delta().text()` and passes on the text delta. Finally `forEach` calls `textDelta.text()` and prints the result. Those three calls are the route from a raw event to generated text.

**An event with no content block delta.** It too passes through `peek()` and is recorded. The first `flatMap` then has nothing to forward, so nothing is printed for it.

Both events reach the accumulator because `peek()` stands before the two `flatMap` steps, at the point where the pipeline still holds raw events.

**After the last event.** The try-with-resources block that owns the `StreamResponse` ends, and `message()` returns what the accumulator has built. `MessageAccumulator`, found in `com.anthropic.helpers`, exists for this double need: the user sees text incrementally, and the program still ends up with a `Message` resembling the result of a non-streaming call.

The listing prints with JDK 25's `IO.print`; the SDK itself runs on Java 8 or later, where `System.out` does the printing.